**One team on AWS, one on Google Cloud: who can submit batches?**

*Two teams at my company use Claude through different clouds. Both want to send large piles of requests and collect the answers later. Does one of them get a shorter model list?*

Neither does, provided they use the platforms below. The feature you're describing is batch processing through the Message Batches API, which handles Messages API requests asynchronously. Three platforms offer it:

- Claude API
- Claude Platform on AWS
- Claude Models on Google Cloud (Anthropic managed)

On each of the three, batch processing for the Messages API is available with all models, and its status is stable. Have each team confirm that its access is through the offering with that exact name.